**After updating a user profile, do I need a second call to learn whether Anthropic has restricted that customer?**

The update response already includes that information. On Claude Platform, each user profile returned by a create, retrieve, update, or list request carries two enforcement fields. `enforcement_status` sums up the profile's open restrictions and bans in one value, and `enforcement_actions` lists them individually. You can read both from whichever of those four responses you have.

There is one platform exception. On Claude Platform on AWS, the enforcement fields don't always report actions, so a profile there that shows no restriction or ban isn't proof that none is open.